**Odd asymmetry in Claude Managed Agents: under `auto`, safe `grep` calls just happen, but safe calls to my own tool show up for my code to handle. Bug?**

That behavior is expected, and it follows from who executes the tool. For built-in tools such as `grep` and for MCP tools, a call that the `auto` permission policy finds safe executes as it would under `always_allow` and never reaches your client for approval.

A custom tool is run by your application, so a safe call still has to come to you. It arrives as an `agent.custom_tool_use` event marked `allow`. Your code reads the event's `evaluated_permission`, runs the tool if the call is allowed, and sends back a `user.custom_tool_result` event.